The deployment scripts that Kwame inherited are brittle, and he wants to see each edit before an AI assistant touches them. His current safeguard is to begin every request with "check with me first."

Claude Code has a setting for this: manual mode. In manual mode, Claude asks before changing a file or running most commands. The wording is "most," so not every command triggers a prompt.

Kwame has to select it, because new terminal and VS Code sessions start by default in auto mode, where Claude works without routine prompts and a separate model, the classifier, checks actions such as shell commands and network requests. To switch, he presses Shift+Tab until the status bar shows "manual mode on." When he works in Claude Desktop, he chooses "Manual" in the mode selector.